# Usage credits and the prompt cache TTL in Claude Code

Usage credits are what Claude Code draws on after a Claude subscriber exceeds the plan's usage limit, and that usage is billed. At that point Claude Code moves the main conversation from the one-hour prompt cache TTL (time to live) down to five minutes, since the shorter TTL charges a lower rate for cache writes. The hour does not carry over by default. To hold on to it, choose the TTL yourself, for example by setting `promptCacheTtl` to `1h` on Claude Code v2.1.242 or later.